**Approved once, never looked at again**

A product designer clicks through the install prompt whenever he adds a new capability to his AI application. He has never read what the individual actions claim to do, and he has no idea whether any of them changed after he accepted them months ago.

Each capability comes from a local Model Context Protocol (MCP) server, which exposes tools with descriptions, and which is launched by his MCP client, the host application. The MCP security checklist for a personal machine covers both of his gaps in one item: skim each server's tool descriptions, and use a client that re-prompts when a tool definition changes.

He goes through the servers in his client's configuration, skims the tool descriptions of each, and checks that his client asks again after a definition changes. The same checklist also has him pin each server's version and remove unused servers.